**The 10-minute margin, lock and hold in the Python refresh sample**

`REFRESH_MARGIN_SECONDS` sets when Anthropic's Linked billing refresh sample (Claude Platform OAuth, beta) acts: once the access token has under 10 minutes left. Call the refresh function for each customer more often than that.

```python
REFRESH_MARGIN_SECONDS = 600
connection_locks: defaultdict[str, threading.Lock] = defaultdict(threading.Lock)
```

A lock for each customer is held from reading the stored tokens until the new ones are stored; it doesn't reach other replicas. The sample also marks the stored tokens `on_hold` before the refresh token leaves the process, so a crash can't lead to a second send.